Someone deciding how to start using Anthropic's Claude has five ways in. For a phone, the choices are Claude for Android and Claude for iOS. For a desktop computer, there is Claude Desktop. Visiting claude.ai leads to the interface called Chat. The remaining route, which includes an application programming interface, is the Claude Console / API, and it brings the total number of interfaces to five.